**Q: One of my Claude Code rules under `.claude/rules/` is really a symlink to a shared file. I remember having to exclude it by the real target path. Is that still required?**

Not from Claude Code v2.1.239 onward. A pattern in `claudeMdExcludes`, the setting that skips instruction files by path or glob, can be written against either of two paths: the file's path under `.claude/rules/` or its link target. Matching either one excludes the file. This holds whether the link is the file itself or the directory that contains it. Your memory fits older releases: before v2.1.239, only a pattern matching the link target excluded the file, so keep targeting that path on those versions. Patterns are compared with absolute file paths in glob syntax.